A school-timetable builder reads teacher availability from a folder on the developer's laptop and checks rooms through a local function, `room_is_free`. On Claude Managed Agents (beta), built-in tools run in the session sandbox against `/workspace`, so both dependencies need a new route.

Upload the availability files through the Files API and mount them on the session as `resources` (`Resources` in C# and Go).

The function keeps running in the developer's process. It is declared on the agent as a `{"type": "custom", ...}` tool, and the event loop runs it in response to `agent.custom_tool_use` events. In Python, with `stream` as the session's event stream:

```python
for event in stream:
    if event.type == "agent.custom_tool_use":
        result = room_is_free(**event.input)  # returns a string
        client.beta.sessions.events.send(
            session.id,
            events=[{
                "type": "user.custom_tool_result",
                "custom_tool_use_id": event.id,
                "content": [{"type": "text", "text": result}],
            }],
        )
```

The `custom_tool_use_id` field carries the ID of the event being answered.